Losing a single worker is considered normal in a multi-agent proof run under the math-proof plugin: a subagent that errors, is interrupted or replies with nothing is noted in `index.md` / `state.md`, and the protocol carries on. The orchestrating Claude session is also told that nobody will reply to it, so pausing for confirmation, asking how to proceed or quitting early over a problem are all ruled out. Only the end of the protocol or an explicit stop rule ends the work. These instructions belong to the `/math-proof:siege` skill.